Sofia's travel-research agent makes dozens of searches per question. Most results are routine, but now and then a page contradicts everything found so far. She wants the model to pause and reason at those moments without deliberating after every ordinary lookup, and her attempts to script that decision herself have been clumsy.

Adaptive thinking in the Claude Messages API leaves the decision to the model. In an agentic loop, where the client calls the model, handles the response and calls again, it lets Claude think between tool calls when a result is surprising and skip thinking when it is not. The Claude Cookbook's agentic search harness uses it with `claude-sonnet-5-5`, set as a request-level parameter in the Python SDK:

```python
request = {
    "model": "claude-sonnet-5-5",
    "max_tokens": 64_000,
    "thinking": {"type": "adaptive"},
    "messages": [{"role": "user", "content": [{"type": "text", "text": "..."}]}],
}
```